**`/upgrade` in Claude Code**

`/upgrade` opens the upgrade page in your browser so that you can switch to a higher plan tier from Claude Code. When no browser can open the page, for example over SSH, the command prints the page's URL above its sign-in prompt. Printing the URL requires Claude Code v2.1.323 or later.

```
/upgrade
```